**Decision guide: sending long Claude API requests**

A Messages API call with a large `max_tokens` value should not go out as a plain non-streaming request. Certain networks close idle connections after a period that varies, and the call can then fail or time out with no response from Anthropic. For long-running work, particularly anything beyond 10 minutes, consider the streaming Messages API or the Message Batches API. These questions narrow the choice.

**Is the network unreliable?** The Message Batches API helps here. You poll for results, so the job does not depend on one connection staying up without interruption.

**Do you want to process output as it arrives?** Use the streaming Messages API and handle its events incrementally.

**Do you want a single finished message?** Stream anyway and let the Anthropic SDK consume the events. In Python, calling `get_final_message()` on the stream opened by `client.messages.stream(...)` yields a complete `Message` object, the same as a non-streaming call would return.

**Are you calling the API directly, without an SDK?** Set a TCP socket keep-alive, which can lessen the effect of idle timeouts on some networks. The Anthropic SDK already sets a socket option for this.

**Could the request hit the server's time limit?** Resumable Messages, a beta feature, can be enabled for that case. With it on, reaching the limit produces a 200 response whose `stop_reason` is `"server_timeout"`, in place of a `timeout_error`.